Every `web_search` call in a Claude Managed Agents session returning an error result, while the session keeps going, is the pattern seen when the organization has web search turned off. The same holds for `web_fetch` and the web fetch setting. The cause lies at the organization level: an admin controls these two settings, and they apply in sessions too. They are found on the Capabilities page of the Claude Console, at `https://platform.claude.com/settings/capabilities`.